**Which Operations plugin skill handles a risk register, and what do I say to trigger it?**

That is the `risk-assessment` skill. Within the Operations plugin in the Claude plugin marketplace, it identifies, assesses, and mitigates operational risks. The phrase "risk register" is itself one of its listed triggers, meaning the wording that calls on the skill. The others named in its description are "what are the risks", "risk assessment", and "what could go wrong". The triggers therefore span formal terms such as "risk assessment" and plain questions such as "what could go wrong".